The Google Cloud identity of Claude Code's self-hosted Agent Proxy must not hold the rights that are ruled out to protect the proxy's VM and its disk, such as reading disks. Check roles at each level, starting from each VM's disk and service account and going up to the organization. Include read-only roles in the check, because some of them include read access to disks.